**What can I spend the Agent SDK credit on?**

*New here. My Claude plan mentions a monthly Agent SDK credit. Is that only for code I write myself?*

Your own code is one of four covered uses. The credit, offered to eligible Pro, Max, Team, and Enterprise users starting June 15, 2026, pays for:

- Claude Agent SDK usage in your own projects, in Python or TypeScript
- The `claude -p` command, which runs Claude Code in non-interactive mode
- The Claude Code GitHub Actions integration
- Third-party apps that authenticate with your Claude subscription through the Agent SDK

An app that someone else built on the Agent SDK therefore draws on your credit when it authenticates with your Claude subscription, even though you wrote none of it.